**Severity-scored classification beyond the Claude API**

People who run Claude Code through Bedrock, Vertex AI or Foundry, or who have telemetry disabled, get severity-scored classification starting with release 2.1.236. It came as part of a wider alignment, in which those setups adopted the defaults used on the Claude API. The component whose defaults were aligned is the classifier behind Claude Code's auto mode.